**Troubleshooting the Google Cloud side of Anthropic CMEK**

These entries cover problems met while preparing a Google Cloud KMS key as a customer-managed encryption key (CMEK) for Claude Platform, Claude Enterprise, or Claude Models on Google Cloud (Anthropic managed).

**The grant to Anthropic's service account is blocked.** Check whether your Google Cloud organization enforces domain restricted sharing, the constraint named `constraints/iam.allowedPolicyMemberDomains`. When enforced, it stops the grant. Two fixes are available: add an exception at the project level, or allow Anthropic's Cloud Identity customer ID. To get that ID, contact Anthropic.

**You can't create the key ring or key, or can't change the key's permissions.** Confirm that the Cloud KMS API is turned on. Then confirm that your account can create key rings and keys and set IAM policy on them. `roles/cloudkms.admin` covers this, and an equivalent role is acceptable.

**Cloud Logging shows no record of Anthropic using the key.** Cloud KMS Data Access audit logs start out disabled. Turn on both Data Read and Data Write so that Anthropic's use of the key is recorded.

**An email or chat message supplies a service account address to grant.** Don't use it. The one principal that should receive access for Anthropic is:

```text
anthropic-cmek-client-us@gcp-anthropic-cmek-clients.iam.gserviceaccount.com
```

**The service account holds one role on the key.** It needs two, Cloud KMS CryptoKey Encrypter/Decrypter (`roles/cloudkms.cryptoKeyEncrypterDecrypter`) and Cloud KMS Viewer (`roles/cloudkms.viewer`). In the console's **Grant access** dialog, click **Add another role** to add the second, and check that **Resource** shows the key. If it shows the key ring or the project, the grant has the wrong scope.